**Migration checklist: moving a web-reading agent from Claude Managed Agents to Microsoft Foundry**

Suppose an agent that reads product manuals runs on Managed Agents and depends on web fetch, the tool with which Claude retrieves full webpages and PDF documents. Work through these checks before adding Microsoft Foundry as a target.

1. **Confirm where the current build can already go.** Web fetch through Managed Agents is available on all models on the Claude API, Claude Platform on AWS and Claude Models on Google Cloud (Anthropic managed). Among those three, the tool remains available through the same API.

2. **Expect an API change on Foundry.** For web fetch, Foundry lists the Messages API alone. This holds whether Azure or Anthropic hosts the deployment, and all models are covered in both cases.

3. **Declare the tool yourself.** In Managed Agents, web fetch is on by default once the agent toolset is added. A Messages API request needs an explicit entry in `tools`:

   ```json
   {
     "type": "web_fetch_20250910",
     "name": "web_fetch",
     "max_uses": 5,
     "citations": {"enabled": true}
   }
   ```

4. **Move the settings.** Domain lists and `max_content_tokens` go from the toolset's `web_fetch` entry to the tool definition. `max_uses` and `citations`, which Managed Agents lacks, can now be set there.

5. **Match the version to the host.** The `web_fetch_20250910` entry above suits either Foundry host. An Anthropic-hosted deployment also accepts `web_fetch_20260209`, `web_fetch_20260309` and `web_fetch_20260318`. An Azure-hosted deployment stops at the basic version and has no response inclusion, cache bypass or dynamic filtering (Claude running code to filter fetched content before it reaches the context window).